A woman who sells homemade jam at a weekend market needs a small design for her jars. The print shop has told her it accepts PDF or EPS, and she also wants a picture version for her online shop page. She uses Claude and wonders whether it can hand her finished files in those formats.

SVG Logo & Icon Maker fits this request. It is a plugin listed in the Claude marketplace on claude.com, and it produces a logo, icon, badge or label as a PNG, PDF or EPS file. A jar label is one of those four kinds of graphic, and the three formats cover both her needs: PDF or EPS for the printer, PNG for the shop page. To get the plugin, she opens its marketplace listing and selects "Add to Claude", which opens in a new tab.